**feature-risk-assessment: header and save location**

The feature-risk-assessment skill, in the product-legal plugin of Anthropic's claude-for-legal repository, takes two output settings from the plugin's configuration file:

```
~/.claude/plugins/config/claude-for-legal/product-legal/CLAUDE.md
```

First, it tells Claude to prepend the work-product header found under `## Outputs` in that file. The header differs by user role, and `## Who's using this` covers the role. Second, it tells Claude to save the finished assessment wherever the file's Launch review process entry says review docs go.